At a meal-kit company, the support operations lead uses Claude to send incoming messages to the right team. Plain requests arrive where they should. Trouble comes from messages such as "My box is late again and I'm done with this," which could belong to shipping or to cancellations.

These hard-to-classify messages are edge cases, and showing Claude examples of them is the fitting technique. The evaluation set of the Claude Cookbook guide "Retrieval augmented generation" (July 2, 2024, written for Claude 3-era models) holds that giving Claude examples of edge cases can improve its performance when routing support tickets. An answer that Claude 3.5 Sonnet judged correct in the recorded run covered four kinds: implicit requests, emotional prioritization, intent versus routing, and issue prioritization. The lead can gather misrouted tickets of these kinds and add each to the prompt with its proper destination.